`/litigation-legal:demand-intake [title]` is a command in the litigation-legal plugin of Anthropic's claude-for-legal repository, and it is step one of the plugin's two-command demand-letter workflow. It takes a title, runs an adaptive intake and writes `intake.md`.

```
/litigation-legal:demand-intake [title]
```

The resulting `intake.md` is the file in a letter's `demand-letters/[slug]/` folder that covers context gathering, strategy, leverage and privilege filters.